A new hire at a logistics firm has two weeks to learn a large internal system and cannot tell which parts she understands and which she has only skimmed. She wants something visual she can poke at. Anthropic's GitHub repository anthropics/claude-plugins-official has a Playground plugin for Claude Code whose playground skill builds playgrounds: self-contained HTML files where the user explores through controls and copies out a prompt. The skill's concept-map template fits her case, because it is meant for playgrounds about learning, exploration or mapping relationships. It names four such uses: concept maps, knowledge gap identification, scope mapping, and task decomposition with dependencies. Her problem is knowledge gap identification. The template lives at `plugins/playground/skills/playground/templates/concept-map.md`, and adding the Playground plugin to a Claude Code configuration enables the skill.